A startup founder building a travel itinerary planner needs to do a one-time setup from her laptop: a new workspace, plus the identity that her build pipeline will use afterward. Her everyday login only covers work inside a workspace.

As an organization admin, she can sign in with a wider scope using the `ant` command-line tool:

```bash
ant auth login --profile admin --scope org:admin
```

This makes `admin` the active profile. The Anthropic Terraform provider on the Claude API picks it up and can create organization resources such as workspaces, service accounts, federation issuers and federation rules. An exported `ANTHROPIC_API_KEY` wins over a login, so she unsets it first.

The `admin` profile stays active after the apply. To return to her usual profile, she runs:

```bash
ant profile activate default
```